**Q: How did Cox Automotive pick an LLM vendor?**

It ran its own tests. Early in its exploration of generative AI, Cox Automotive built a sandbox environment and used it to methodically evaluate major large language model providers through direct API testing. The company needed a solution that matched its standards for enterprise deployment. According to Anthropic's case study, Claude stood out in that evaluation for strong performance across three metrics that were critical to Cox Automotive: latency, cost and accuracy. The team also particularly valued Claude's model family approach, with Sonnet and Haiku models available via API in Amazon Bedrock.